**Not on the list, yet still eligible for ZDR**

A company missing from Anthropic's eligibility list can still qualify for zero data retention (ZDR) through your product on Claude Platform, provided it holds a direct agreement with you and satisfies criteria Anthropic approved in writing. A listed company needs the same direct agreement. On the covered models, you must not begin ZDR service for a company outside these two groups. Only companies inside them count as eligible end customers.